Mei, a backend engineer at a recruiting firm, has just sent her first query to Zoom through a new interface, and it fails. She wonders whether this interface needs a completely different kind of login from the one her existing Zoom app uses.

According to the GraphQL guidance in the Zoom plugin for Claude, found in the anthropics/knowledge-work-plugins repository, it does not. Authentication for Zoom GraphQL is still OAuth. The guidance also names the most common failure mode: missing scopes, meaning the permissions granted to an OAuth app's token. So Mei's first check should be whether her app has the scopes that the requested data needs. The same plugin includes a `/setup-zoom-oauth` slash workflow, which is for choosing the auth model, scopes and redirect flow for a Zoom app.